**Q: We've got a claim term that could be read two ways, and honestly it changes everything. Which reading will the ip-legal fto-triage skill go with?**

Neither. The freedom-to-operate triage skill in Anthropic's claude-for-legal repository says that claim construction, the interpretation of a claim's terms, "is the attorney's job." Where a term could be construed narrowly or broadly and the choice changes the infringement read, Claude is to flag the term and note both constructions instead of silently picking one. The skill is similarly restrained on indirect infringement (induced or contributory) and divided infringement. Those are flags only: Claude notes that they may apply and require patent counsel, and it does not attempt a full analysis.